Normally a Claude Enterprise primary owner opens `claude.ai/admin-settings/api-access`, shown as **API** under **Organization settings**, to enable the Compliance API. In some tenants both the role and the page differ: a parent organization owner does it, working from the API keys page of admin.claude.com. The deciding factor is whether the parent organization is enrolled in Centralized Management, and enrolled parents follow the admin.claude.com route.